**My plan was to have Claude write invoice text and then render the PDF myself. Can the API produce the PDF for me?**

Yes. Anthropic provides a pre-built Agent Skill, `pdf`, that generates PDF documents through the Messages API. Name it in `container.skills` and enable the code execution tool, which every Skill request needs. With the Python SDK:

```python
response = client.messages.create(
    model="claude-opus-5-6",
    max_tokens=16000,
    container={
        "skills": [{"type": "anthropic", "skill_id": "pdf", "version": "latest"}]
    },
    messages=[{"role": "user", "content": "Generate a PDF invoice template"}],
    tools=[{"type": "code_execution_20260521", "name": "code_execution"}],
)
```

Keep to a model that supports code execution if you change `claude-opus-5-6`. The PDF is saved in the code execution container, and the response gives you a file ID for downloading it with the Files API.